**Using a `checkout` hook that produces non-git files in Claude Code**

After a `checkout` hook runs, a self-hosted Claude Code runner looks for `.git`. If your hook supplies code from something other than a git repository, that check should be bypassed. In self-hosted environments, available to Team and Enterprise plans as a public beta, you do this by setting an environment variable on the runner process, `CLAUDE_RUNNER_SKIP_GIT_VERIFY`, to `1`:

```bash
export CLAUDE_RUNNER_SKIP_GIT_VERIFY=1
```